**Two arrays in my PHP model for Claude structured outputs: one holds `Track` objects, the other plain genre strings. Do both get element types in the schema?**

Only the first. The Claude PHP SDK adds an `items` schema to an `array` property when the element type is a nested `StructuredOutputModel`. You declare that type with either `#[Constrained(itemClass: MyModel::class)]` or a `/** @var MyModel[] */` docblock.

```php
use Anthropic\Lib\Attributes\Constrained;
use Anthropic\Lib\Concerns\StructuredOutputModelTrait;
use Anthropic\Lib\Contracts\StructuredOutputModel;

class Track implements StructuredOutputModel { use StructuredOutputModelTrait; public string $title; }

class Playlist implements StructuredOutputModel
{
    use StructuredOutputModelTrait;

    #[Constrained(itemClass: Track::class)]
    public array $tracks;

    /** @var string[] */
    public array $genres;
}
```

`$tracks` receives an `items` schema, and `/** @var Track[] */` would have worked in place of the attribute. `$genres` is an array of scalars, so it's emitted as an unconstrained `{"type":"array"}`. An `int[]` array gets the same treatment.